**Q: I work on verification pipelines, and I'm curious why math-olympiad spends Opus on twelve separate pattern passes. What's the argument?**

The argument in `model_tier_defaults.md`, a reference file of the math-olympiad skill in anthropics/claude-plugins-official, concerns where capability pays off. The file holds that the Opus tier can execute the deep patterns that need real mathematical judgment, and it names two of them: #19 (base-vs-derived) and #22 (mean-first). Patterns are the targeted checks in `verifier_patterns.md`, and at this tier each of the 12 gets a dedicated verifier. The file says those 12 passes are where the model's capability is best spent, describing the gain as the difference between "be skeptical" and "check THIS specific thing."